Members of a Claude Team or Enterprise organization can't invite outsiders to a chat by default. An admin can allow it, except in HIPAA-ready organizations or ones that use customer-managed encryption keys. Members can then send an email invite to anyone beyond the organization, who signs in with that address to read a view-only snapshot. Admins should note that disabling this later cuts off outsiders from shared chats, and re-enabling it won't bring their access back. The setting in question is Share chats externally.